**Q: I heard Managed Agents has a "no paths" rule for domain lists. Which tool is that about, exactly, and is it something the Messages API has too?**

The rule concerns `web_fetch`. In Claude Managed Agents (Beta, header `managed-agents-2026-04-01`), a domain you list for `web_fetch` in `allowed_domains` or `blocked_domains` cannot include a path, which is the part of a URL after the host. An entry such as `news.example.net` meets the rule, and `news.example.net/archive` breaks it.

It is a difference from the Messages API, not a shared rule, even though both APIs use identical field names. Lists written for Messages API requests therefore need a check for slashes before you place them on a managed agent's `web_fetch` entry.